An events company's Claude agent pays caterers through one tool, and every call to it pauses until the finance lead approves. The developer is about to add Anthropic's "Payments, account numbers, and financial records" block to the system prompt, and a colleague warns that requests could stop reaching the finance lead.

The conflict is real. The person sees a request only when Claude calls the approval-gated tool, yet the block instructs Claude never to initiate or send a payment, which means not calling it.

Two fixes are available. The developer can add a separate tool that only requests or queues the payment, which Claude can use while following the full block. Alternatively, the developer can treat the agent as one meant to send payments: drop the two sentences beginning `Never initiate` and `Prepare the payment request`, and have a person approve each payment call.